**Q: Our Claude Sonnet 5 ticket triage already scores fine on the prompt we wrote for Sonnet 4.6. If accuracy is OK, why touch it?**

Because of the bill. In Anthropic's August 2026 support-desk evaluation (44 tickets, deterministic grading), a prompt audit on the Claude Sonnet 4.6 to Claude Sonnet 5 migration took 14% off the cost per ticket. A prompt audit means removing patterns that were written for the older model, such as "verify twice" or "be maximally thorough".

Accuracy held steady: the differences measured on Sonnet were within noise. So treat the audit on Claude Sonnet 5 as a way to pay less for the same results. The accuracy gain seen in that evaluation, from 92% to 97%, belonged to Claude Opus 5 and should not be assumed for Sonnet.